Claude Fable 5.2, the frontier model, was tested without subagents on Anthropic's internal defect-search benchmark. From `low` to `high` effort it scored 1.6 to 5.9 points above Claude Opus 5.5 alone at `high`, and cost 1.5 to 2.4 times as much. Compared with Claude Fable 5.1 alone at matching effort, it was ahead on both measures:

| Effort | Points higher | Cost lower by |
| --- | --- | --- |
| `low` | 3.6 | 32% |
| `medium` | 3.8 | 37% |
| `high` | 6.1 | 21% |